**Getting Claude to load a plugin skill at the right moment**

For Claude to pick up a plugin's skill when someone mentions a receipt, the skill has to spell out that situation, since a summary of the file isn't what to write there. The wording goes in the `description` line of the frontmatter in `SKILL.md`, which Claude reads to choose when to load the skill. Below the frontmatter come steps naming the bundled MCP connector's tools, such as calling the expenses connector's `create_report`. The top of `skills/file-expense/SKILL.md` looks like this:

```markdown
---
name: file-expense
description: File an expense report. Use when the user mentions a receipt, reimbursement, or expense, or asks to submit spending for approval.
---
```